Every tool in a used-instrument marketplace's chat assistant shares one wrapper. It takes the tool's output, adds a header such as "Summarize these listings and suggest an offer price," and returns the combined text to the Claude API as the `tool_result`, the block that hands tool output back to Claude. Claude keeps treating these results as prompt injection: it refuses to act on them or asks buyers to confirm the header's directions.

The wrapper is the likely cause, since Claude is trained to view instructions within tool results as potentially untrusted third-party content. The fix has two parts. Each `tool_result` is cut down to just the data, in this case the listings. The application's own instructions move out of it, into a `user` turn after the `tool_result` block or, on supported models, into a mid-conversation system message.